**Q: When I list my agents on Bedrock, `model` has just one key inside it. Is my response being cut short?**

Nothing is being truncated. In a List Agents response for Claude Managed Agents on Amazon Bedrock (`GET /anthropic/v1/agents`, beta), the `model` object tells you which model the agent uses, and a list returns only that model's `id`. For example:

```json
"model": {
  "id": "us.anthropic.claude-sonnet-5-5"
}
```

Keep in mind that `model` is an object, not a plain string, so your code should read `model.id` to get the identifier. The object's type is `BetaManagedAgentsBedrockAgentListItemModel`, and the `id` inside it is typed `BetaManagedAgentsModel`.